**Q: When something breaks, I figured the safest reply blames "the system" and opens with the fix. Does /draft-response in Anthropic's customer-support plugin follow that approach?**

No, its principles point the other way on both counts. A response should acknowledge the customer's situation before jumping to solutions, and it should take responsibility when appropriate by saying "we" rather than "the system" or "the process". The skill also says never to overpromise, never to mislead and never to hide bad news in jargon. Every response should carry a clear next step or call to action. The customer's mood matters too: with a frustrated customer the reply should be empathetic first, and with an excited customer it should be enthusiastic.